**Processing order in a FHIR transaction**

The processing order of a FHIR transaction Bundle is fixed, according to the bundle reference in the `fhir-developer` skill of Anthropic's Claude for Healthcare plugin. It applies regardless of the order in which entries are listed in the bundle:

1. DELETE
2. POST
3. PUT/PATCH
4. GET

The skill gives the reason as well: this sequence allows references to work correctly within a transaction.